Building a new dashboard or a custom app, setting up a schedule or a routine, exploring content that teammates built earlier, and asking a question about the business are all tasks that one Claude marketplace plugin is listed as handling. That plugin is Omni Analytics, which works through Omni's semantic model and is added to Claude from its marketplace page.